Midway through a camp registration that his agent started, a father decides to fill in part of the web form himself. He asks what the agent can see while he types and after he steps back.

Claude Duet lets a user take control of its browser, a feature Anthropic added after the October 2026 research preview launch. While the father is in control, Claude doesn't see the page as he works.

That changes at the handoff. When he gives control back, Claude may be able to see what is on the page at that point, including anything left in a form. Text he typed into the registration fields could become visible to Claude if it is still on the page when Claude Duet resumes.